**New to evals here. My grader gives each answer three scores plus a comment from a judge. Can one row hold all that, or is it pass/fail only?**

One row holds it all. In `results.jsonl`, the per-case results file of the hill-climbing loop for Claude apps, `grade` accepts three forms: a bool, a single number, or a dict mapping metric ids to numbers. Three scores call for the dict.

The judge's comment goes in `explanation`, an optional key beside `grade` that maps a metric id to the judge's reasoning. It is meant for judge-kind metrics, those declared with `"kind": "judge"`.

```json
"grade": {"pass": 1, "quality": 7.2, "verbosity": 3.0},
"explanation": {"quality": "Cites two sources; balanced."}
```